**The Claude Agent SDK quickstart agent**

The quickstart agent of the Claude Agent SDK, written in Python or TypeScript, autonomously reads `utils.py`, identifies the edge cases that would crash, and edits the file to add error handling. The two crashes are division by zero in `calculate_average([])` and a TypeError in `get_user_name(None)`. While working it prints its reasoning and each tool call, then `Done: success`, where `success` is the `subtype` of the result message.

```python
def calculate_average(numbers):
    total = 0
    for num in numbers:
        total += num
    return total / len(numbers)


def get_user_name(user):
    return user["name"].upper()
```